**System-prefix breakpoint with an automatic tail**

The robust prompt caching layout for Claude agent loops has two parts. An explicit `cache_control` marker goes on the last block of the static system prefix, giving that expensive shared text a guaranteed cache read point no matter what later happens in `messages`. A top-level `cache_control` field then enables automatic caching for the growing conversation tail, on models and platforms that offer it.

```json
{
  "cache_control": {"type": "ephemeral"},
  "system": [
    {"type": "text", "text": "<static agent prompt>", "cache_control": {"type": "ephemeral"}}
  ],
  "messages": [
    {"role": "user", "content": [{"type": "text", "text": "Start the task."}]}
  ]
}
```